A data team lead notices a download error in the log of every agent container her team starts. The sessions still finish, but she worries that something is misconfigured and spends a morning checking network settings.

If she is running the Daytona demo from anthropics/claude-quickstarts, the message is expected. By default, skills are not downloaded into the Daytona sandbox. The skills API only accepts the environment key, the credential for the self-hosted environment, and the demo deliberately keeps that key on the host running `daytona_webhook.py`, because the agent runs arbitrary bash and could read anything the sandbox holds. The sandbox has only a per-session secret, which the skills API does not accept. So `sandbox_runner.py` logs this line and carries on:

```
failed to download skill
```